Closing a slow job in the history isn't always the whole cleanup. Say Claude launched a build through an async tool on the Claude Messages API, got a `running` result, then asked to pause by calling `wait`, and the application stored that response without replying. When the user cancels, the message that carries the build's `failed` result also has to cover every call in that final response that lacks a result. For the outstanding `wait` call, the recommended wording stays the usual one even though the job was cut short: `A result arrived.`